Priya runs finance at a small software company, and the engineering lead has asked her to approve spending on AI tools that help write code. She asks whether such tools are an extra for large firms or something engineers now treat as standard.

One view comes from Anthropic, in its guide "Scaling Agentic Coding Across Your Organization." The guide says that over the year before it was written, agentic coding tools like Claude Code became "table stakes for engineers," meaning a baseline expectation. It also describes them as "a force multiplier for organizations of all sizes," wording that includes a small company like Priya's as well as a large one.

When Priya cites this in her budget review, she should present it as Anthropic's characterization. The guide uses the claim to set up its main question for technical leaders: how to scale these tools from early adopters to an entire engineering organization.